He ran the replay script, saw a plan printed and found no new usage on the account. The developer, who maintains a museum audio-guide chatbot on Claude Fable 5.2, wonders whether his API key is wrong.

The run behaved as designed. `drop_block_probe.py`, the script that replays captured conversations to measure preserved-thinking breaks (earlier `thinking` blocks invalidated by an edit to the history), sends nothing unless `--yes` is given. A bare invocation prints the plan and stops:

```text
python3 shared/preserved-thinking-migration/drop_block_probe.py captures/
```

Adding `--yes` starts the real replay:

```text
python3 shared/preserved-thinking-migration/drop_block_probe.py captures/ --yes --json probe.json
```

Every request replayed against `/v1/messages` is billed, so he should limit the first attempt. `--max-requests` caps the number of requests, and `--max-conversations` caps the number of conversations. He can widen the run once the small one gives usable results.